**Q: Designing our onboarding table for Claude Managed Agents customers. What do I save so I can recognize their grants later?**

Save the full customer issuer URL. In workload authorization grants (beta, by request), the customer issuer is an Anthropic URL that identifies the organization running the agents. Do this once per customer: get the URL from them over a channel where you can confirm who they are, check that it begins with `https://identity.anthropic.com/issuers/`, and store the whole URL against their account or accounts. When a grant, which is a signed JWT, arrives at your token endpoint, its `iss` claim must equal one of those stored URLs exactly. Anything else fails the issuer check.